**Briefing: a Code w/ Claude 2026 session on production prompts**

Code w/ Claude 2026 San Francisco included a session about keeping prompts working while the system around them changes. Its page on claude.com states the subject in one line: "How to build and maintain production prompts through model and architecture migration."

That line names two tasks and two kinds of change. The tasks are building production prompts and maintaining them, where a production prompt is one used in a live system. The changes are migration of the model and migration of the architecture. In ordinary engineering usage, the first means moving from one model to another, and the second means moving from one system design to another.

The session was recorded at the San Francisco event, and claude.com lists the recording at this address:

`https://claude.com/code-with-claude/session/sf-the-prompting-playbook`

The last part of the address, `sf-the-prompting-playbook`, identifies the session page. Alongside the topic line, the page carries this description: "Keynotes, demos, and conversations with the teams behind Claude. Recorded at Code w/ Claude 2026 San Francisco and ready to replay."